**The Boundaries of a Zoom Video SDK Session in Flutter**

The Zoom plugin is a Claude plugin for planning, building and debugging Zoom integrations. It is partner-built and lives in Anthropic's knowledge-work-plugins repository on GitHub. Its Video SDK skill recommends an execution flow for Flutter apps, a lifecycle of six steps:

1. Initialize the SDK with `InitConfig`.
2. Register event listeners and app state handlers.
3. Join the session with a signed token.
4. Start audio, video and share flows through helpers.
5. Handle participant and session events and quality telemetry.
6. Leave the session and run cleanup.

Two of these steps come before the app has entered a session. The first is initialization. The app calls `initSdk(initConfig)`, passing an `InitConfig`, and in the recommended order this call precedes both listener registration and the join.

Registration is the second. Once the SDK is initialized, the app registers a `ZoomVideoSdkEventListener`, the Video SDK's event listener, along with handlers for app state. The plugin places this step ahead of the join, so the listener is already registered when the app enters the session.

The final step closes the lifecycle and has two parts in a set order. The app calls `leaveSession` first and runs cleanup afterward, which makes cleanup the last action in the flow.

An app that follows the plugin's recommendation therefore opens with `initSdk(initConfig)`, registers its listener and handlers next, and finishes with `leaveSession` followed by cleanup. Joining, media and event handling occupy steps three through five, between those two ends.